Some code has to be worked on where it lives: a cloud virtual machine, a dev container, or a server that has particular hardware or installed dependencies. Claude Desktop covers this case by running Claude Code on that remote machine while the developer keeps using the app's Code tab as the interface. The feature that does this is the SSH session.